After scripting workspace setup with the Admin API, a developer at a résumé-review service for staffing agencies tries to register each agency as a customer the same way. He searches under `client.beta.organization` in the Python SDK and finds nothing suitable.

He is searching in the wrong place. `client.beta.organization` holds the Admin API, which manages the Anthropic organization itself: members, invites, workspaces and API keys. End customers are represented by user profiles, a separate API with its own top-level accessor, `client.user_profiles`:

```python
profile = client.user_profiles.create(
    name="Example Corp",
    external_user_details={"reference_id": "cust-123"},
)
```

The credential differs as well. On the Claude API, `/v1/user_profiles` takes a Developer API key or a token with the `workspace:developer` scope, from a person or service account with the developer role or higher. His Admin API key doesn't qualify. Because the agencies use his product, `access_type` is omitted and defaults to `application`.